**Briefing: Tsukumo Labs at Code with Claude**

Tsukumo Labs Inc. builds Claude-powered agents from records of desktop work. The company starts with opt-in desktop traces, meaning records of activity on a computer that are collected on an opt-in basis. It turns those traces into specs, which are reviewed and then run as agents powered by Claude.

*The session.* The Code with Claude agenda listed two people from Tsukumo Labs Inc., Hitoshi Tsuyuki and Sumiki Hori, for a session titled "The last mile is the spec." It was scheduled on the Founder stage from 13:15 to 13:45 and marked as presented in Japanese.

*The problem it described.* According to the session's description, Tsukumo Labs kept hitting one wall after six months of enterprise AI work in Japan. The hard part of going from traces to specs was segmentation: taking noisy activity that crosses several applications and dividing it into stable patterns.

*The argument.* The description draws a broader claim from this. It holds that for most Claude-powered products, the bottleneck is neither the model nor the harness, the software that surrounds and runs the model. The bottleneck it names is "the missing observation layer upstream of every prompt." The claim belongs to the session description, and it is framed as applying to most Claude-powered products, not all of them.